Customer support is one of the use cases on Anthropic's Claude in Microsoft Foundry page. Anthropic says there that Claude can handle three kinds of support work: ticket triage, on-demand complex inquiries using rich context awareness, and multi-step support workflows. It adds that Claude does all of this "with conversational responses and a warm tone." The description refers to Claude in general and does not specify a model version.